The Claude Code Migration Kit's `settings.json` deliberately contains no deny rule for editing the rulebook, `RULEBOOK.md`. Permission rules can't express "read-only for loop agents, writable for the human," so the kit enforces that rule in two other ways. The first is prompt contract: every kit prompt queues amendments instead of applying them. The second is review: a diff touching `RULEBOOK.md` inside a batch is an automatic finding.